Before a long meeting, Kwame had Claude edit six files in his billing service and make three commits. When he sent a new message afterward, the repository looked exactly as it had that morning.

Kwame's session runs in a Claude Code self-hosted environment, in public beta on Team and Enterprise plans, where cloud sessions execute on runners his company deploys. During the meeting the session was released, and his message resumed it on a fresh runner. That runner cloned the repository again from the session's starting branch, so everything that hadn't been pushed, commits included, was lost.

Having Claude push its work before he steps away protects it. His operator can also set `--push-outcome-on-release` on every runner, after restricting who can push to `claude/*` refs on the remote, for a best-effort push of committed work before release. Uncommitted changes are lost even with that flag.